**Letter to a colleague whose first assignment is a slow Claude agent**

You already know our eval hill-climb, where each round makes one change and reruns the cases. Don't start there. One change per round cannot test options together, and speed work needs that. Begin with a latency search, which measures model, effort and thinking jointly and then tries the remaining changes in combination on the best of those settings. The loop returns afterward, once model and effort are fixed, to climb prompt-text changes. Its saved state is useful throughout.

Some loop habits give way, since latency rules take precedence wherever the two disagree. Quality is judged against the bar set for the latency work, not "within noise of baseline"; those are the same only if nobody gave a bar. The tasks that the latency work set aside, and its final re-run, stay in force. Timed runs use a fixed concurrency, so resist turning it up to the maximum.

Before you announce a gain, check it against the noise rules. Interleave the configurations. Give the one you intend to keep three full passes, and give its comparison baseline three as well. Measure from the same client over the same path each time. If the numbers still don't separate, write "can't tell".

One trap deserves its own paragraph. The runner scaffold records a field named `latency_s`, and it leaves out failed attempts and the time spent waiting to retry. If you suspect retries are behind the slowest requests, that field won't show them, so record the waits and attempts on their own.